**Q: A pop-up tab appeared during a `screenshot`. I reported it, yet it reached Claude one call late. Fix?**

Add a brief text block, such as `Screenshot captured.`, next to the image. In the Claude API's browser use tool (`browser_toolset_20260801`), the API renders your `browser_state` tab inventory as a Tab Context footer appended to the result's text. A result with only an image has no text, so nothing is rendered and nothing is remembered from it. The tab context surfaces later, on the next result that has both text and a `browser_state` block.

One exception exists. If the block reports a download event, the API inserts the download lines as their own text block, and the footer comes after them as usual.